**Q: I'm new to this. Some plugin marketplaces belong to our organization and some belong to individual members. How do I ask Terraform for just one kind?**

Set `owner_type` on the `anthropic_beta_plugin_marketplaces` data source in the Anthropic Terraform provider. The argument is an optional string with two available values. `organization` selects the organization's plugin marketplaces, and `user` selects the personal plugin marketplaces that belong to members. This block reads the personal ones:

```hcl
data "anthropic_beta_plugin_marketplaces" "personal" {
  owner_type = "user"
}
```

Change the value to `"organization"` to read the organization's marketplaces. In both cases the matching marketplaces appear in the read-only `items` list.